**Suppose a live run of the single agent loop kit's example comes out with some ugly numbers. My understanding is that they get recorded anyway. Is that so, and what else has to be reported?**

That's correct. The CLAUDE.md in anthropics/single-agent-loop-kit sets the rule "Say what was actually run," and it has three parts. A new live run is stored in `examples/support-desk/example-run/` with the results as they came out, bad ones included. The part of `README.md` headed "What has run on a real model" must be kept true. And when a change was checked only offline, the pull request has to say so. Offline checks include runs with `KIT_MODEL=fake`, the mode for plumbing checks whose scores mean nothing.